**Preparing period-end mark-to-market journal entries with TRES Finance**

Mark-to-market journal entries at the end of a period call for a report that handles the accounting standard in use, whether US GAAP or IFRS. TRES Finance has one that supports both, and it also serves impairment testing under ASC 350, fair value reporting under ASU 2023-08 and the revaluation model of IAS 38 under IFRS. According to the catalog of tres-report-advisor, a skill in the TRES Finance plugin for Claude Code, the report to generate at period-end for this work is Revaluation.